**`BetaStopDetails` in the Anthropic C# SDK**

`BetaStopDetails` is the union type that the `StopDetails` property on a beta message returns. A union holds one of several types, of which a refusal is only one, so code has to check the type before it reads a refusal's fields. The change came in Anthropic C# SDK 13.25.0, released on 2026-12-22. It also broke already compiled code: a library built against an earlier SDK version that reads `StopDetails` on a beta message needs a rebuild, and without one it throws `MissingMethodException`.